Bidders at an online auction ask an assistant about lots while the clock runs, so its developer added a safeguard: if a Claude API call is slow, the same call goes out a second time and the faster answer wins. A wrapper also repeats calls that time out. Now the developer wants follow-up questions to stop uploading the full chat.

Message threads provide that, since each call after a conversation's first sends only its new messages. Both safeguards clash with a thread, though. The duplicate is a hedged request and the wrapper is a client retry, and each sends one call twice.

Before adopting a thread, the developer checks hedging and retries against the thread's field rules and unsupported features. In any timing, retries and failed continues are counted in the time to first token for calls after the first.